**Q: While reading through the re:Invent 2025 coding agent demo I noticed bedrock_entrypoint.py sets a project root variable by hand. What's the story there, and is that considered finished?**

It is a patch for a recorded bug, and LEARNINGS.md in Anthropic's archived repository anthropics/riv2025-long-horizon-coding-agent-demo does not treat it as the final answer. The `PROJECT_ROOT` environment variable was not set in the subprocess environment, so this code fix was applied to `bedrock_entrypoint.py`:

```python
env['PROJECT_ROOT'] = '/app'
```

LEARNINGS.md says the root fix still needed is to make this the default behavior in `claude_code.py`, rather than requiring `bedrock_entrypoint.py` to set the variable explicitly.